**Q: What allow list mistakes break the hardening check in claude-agent-sdk-typescript?**

Four conditions on the network allow list, `.github/egress-firewall.yaml`, make `.github/workflows/workflow-hardening.yml` fail in the anthropics/claude-agent-sdk-typescript repository:

- The allow list is missing.
- The allow list is empty.
- The allow list is not set to `mode: enforce`.
- The allow list names a host with `*`.

That list names the hosts that GitHub Actions jobs calling Claude may reach, besides any that GitHub's firewall allows by default, and `mode: enforce` is what makes the firewall block the rest. The repository's CLAUDE.md says not to skip or weaken the check, and to follow the allow list file's header when adding a host.